**Q: Our egress firewall allows 443 and I figured that covers an MCP tunnel for Claude Platform. Anything else to open?**

Port 443 alone is not enough. A host running the Docker Compose deployment of MCP tunnels (research preview) needs two outbound paths:

- `api.anthropic.com` on 443 TCP
- the tunnel edge on 7844, over both TCP and UDP

Make sure your rule for 7844 includes UDP as well as TCP.

The host also has to reach your own MCP servers. At least one must be running and reachable from the host at the address you list under `routes`, the part of the tunnel proxy's configuration that maps subdomains to upstream URLs.